**Is the npm package for Claude just called `anthropic`?**

*That's the name on PyPI, so I guessed it carried over.*

On npm, the Anthropic TypeScript SDK has a scoped name, `@anthropic-ai/sdk`:

```bash
npm install @anthropic-ai/sdk
```

Import `Anthropic` as the default export, construct it with `new`, and `await` the call to `client.messages.create`. The parameter keeps its underscore as `max_tokens`, even in TypeScript. Here is a request to Claude Opus 5.6, whose model ID is `claude-opus-5-6`:

```typescript
import Anthropic from "@anthropic-ai/sdk";

const client = new Anthropic();
const message = await client.messages.create({
  model: "claude-opus-5-6",
  max_tokens: 1024,
  messages: [{ role: "user", content: "Explain closures in one paragraph" }]
});
console.log(message.content);
```

The response text from Claude Opus 5.6 is delivered through `message.content`.